How can a dashboard show whether Claude really had its earlier reasoning on a given turn? The team behind a sales-call coaching tool has been guessing from answer quality, because requests succeed either way after their pipeline moves a session from Claude Fable 5.1 to Claude Opus 5.5.

The Claude API reports this directly. The response field `input_transformations` lists the thinking blocks, meaning reasoning sent back from earlier turns, that the API dropped or let through. Logging that field for every response replaces the guesswork.

It matters because preserved thinking, the feature that decides which returned blocks a model can use, sometimes drops blocks without an error. Claude Opus 5.5 can't read Claude Fable 5.1's blocks, so the API drops them for that request, doesn't bill them, and Claude answers without that reasoning.